Now and then, the unpack step of a seed supplier's Python packaging job crashes on a plugin zip, even though the preceding fetch logged success. The job treats status `200` as proof that the file is whole.

With the Plugins API for Claude Enterprise, an incomplete archive download can still have status `200`, and the response does not state the archive's size, so there is no length to compare. The check is to open the zip after saving it. The Python SDK streams the file to disk inside a `with` block, using an Enterprise Admin API key with `read:plugins`:

```python
import zipfile

client = anthropic.Anthropic()

plugin_id = "plugin_01Hq3vX8kZcN2mB7pR4tY9wL"
version_id = "pluginver_01Km7tL4pR9xF5sU2zV3jP6q"

with client.organization.plugins.versions.with_streaming_response.download(
    version_id,
    plugin_id=plugin_id,
) as response:
    response.stream_to_file(f"{plugin_id}_{version_id}.zip")

with zipfile.ZipFile(f"{plugin_id}_{version_id}.zip") as archive:
    print(archive.namelist())
```

A file that fails to open should be fetched again before unpacking.